# Reading absence correctly in Claude Tag API results

An empty or short result from the Claude Tag API (beta, Claude Enterprise organizations only) does not always mean that nothing is configured. Three cases come up in audits of Claude's Slack setup.

The first is a lookup by Slack ID that returns no `slch_` ID, the API's identifier for a channel. In a Slack Enterprise Grid, the next attempt uses the Grid's ID. When that also fails, read the workspace with inherited values to see which settings apply.

The second is a channel response that mentions no Bundles. A Bundle is a named set of access, such as connectors and repositories. A channel read doesn't reveal them, and the API has no endpoint that lists the Bundles of a given channel or workspace. The search runs in the other direction, from each Bundle to its targets, meaning its attachments to channels and workspaces. In Python:

```python
import anthropic

client = anthropic.Anthropic()

targets = client.beta.organization.claude_tag.bundles.targets.list(
    "capp_011CZkZjLP1cWxj5EtMmdgbq"
)

for target in targets:
    print(f"{target.id}: {target.type}")
```

The SDK requests more pages as the loop needs them.

The third is a channel that appears in no Bundle's targets. Targets don't show all of Claude's access, and the API's lists leave out some access and some channels altogether. A statement such as "this channel has no repository access" therefore needs a check in claude.ai before it goes into a policy report.